**First week with Claude Managed Agents, and server-sent events feel like a lot. Is there a plain loop in Java that just shows me a session's events?**

There is, and it's called polling: you list the session's events instead of tailing a live stream. In the Anthropic Java SDK the call lives under `client.beta()`, and adding `.autoPager()` to the list result gives you something a for-each loop can walk:

```java
for (var event : client.beta().sessions().events().list(session.id()).autoPager()) {
    System.out.println(event.type() + ": " + event);
}
```

The `session` variable is a session you created earlier, and `session.id()` tells the API which session to list. Each printed line starts with the event's type from `event.type()`, followed by a colon and the event itself.